Suppose a reporting job has just written a PNG to disk and the next step is to ask Claude about it. Using the Claude API C# SDK, read the file into bytes, turn the bytes into a base64 string, and label the string as PNG. The object that holds both the string and the label is `Base64ImageSource`, wrapped in an `ImageBlockParam` beside the question.

```csharp
string imageData = Convert.ToBase64String(File.ReadAllBytes("chart.png"));

var content = new List<ContentBlockParam>
{
    new ImageBlockParam { Source = new Base64ImageSource { Data = imageData, MediaType = MediaType.ImagePng } },
    new TextBlockParam { Text = "Which month has the tallest bar?" },
};
```